**Q: How does the career exploration exercise on Claude Academy work? I only have a short break between classes, and I don't know if I have to use Claude.**

The exercise is called "Career exploration & self-discovery," and it belongs to the "AI in career planning" lesson in AI Fluency for Students. You do it as a conversation with Claude or with any AI you choose. It has four stages: setting up the conversation, gathering information with the AI, reflecting on yourself with the AI's guidance, and creating your career map. The estimated time is 15 minutes, so it may fit your break. That figure is only a guideline, though, and you aren't expected to rush if you need longer.